The benchmark process of the skill-creator plugin's analyzer agent has six steps:

1. Read Benchmark Data
2. Analyze Per-Assertion Patterns
3. Analyze Cross-Eval Patterns
4. Analyze Metrics Patterns
5. Generate Notes
6. Write Notes

In the first step the agent reads benchmark.json, which contains all run results. It notes the configurations tested, with_skill and without_skill, and it works to understand the run_summary aggregates that have already been calculated.